**Planning a bulk publish into one marketplace**

Before a pipeline uploads hundreds of plugins into the same destination, estimate how much room is left. Subtracting the listed plugins from 1,000 can overstate it, because plugins that the Plugins API does not list take up slots too. The figure of 1,000 is one that Anthropic can raise. It is the cap on plugins in a single plugin marketplace of a Claude Enterprise organization.